**Harness progress reminders on Claude Sonnet 5.5: a cap and a retention rule**

A harness progress reminder is a one-turn message, added after tool results, that asks Claude Sonnet 5.5 for a status update during a quiet turn. Two rules apply. First, stop after two or three if the turn stays quiet, because the model can treat frequent harness text following tool results as a possible prompt injection. Second, leave every reminder you have sent in the conversation history on later requests, which keeps the prompt cache and preserved thinking intact.